**Q: As I understand it, the Wingspan plugin for Claude can send new contractors their invites as well as add them. True?**

True. The plugin's `onboarding-contractors` component does three things: it adds contractors to Wingspan, assigns them to an existing engagement, and sends their invites. The word "existing" is part of its description, so the assignment is to an engagement already in Wingspan. Requests that it is meant for include "add these contractors", "onboard these people" and "invite [name] to Wingspan". According to the plugin's listing in the Claude marketplace, onboarding comes with a preview before anything is written.